**Unsupported `effort` in a session override**

`effort` inside a per-session `model` override of Claude Managed Agents has to be a level that the chosen model supports. The override is the `model` object given at session creation, which replaces the agent's own for that session. If it asks for a level the model doesn't support, the API returns a 400 error. The level strings overall are `low`, `medium`, `high`, `xhigh` and `max`.